How can an operator tell, session by session, whether Anthropic took care of repository access? A site reliability engineer at an online bookstore needs that answer for a failed job on her Claude Code self-hosted environment, the public beta for Team and Enterprise plans that runs cloud sessions on runners in your own network.

Her runners use the Anthropic git proxy (`--use-anthropic-git-proxy`). On Claude Code v2.1.267 or later, a runner logs one of two lines for each session:

* A `[runner:session]` line containing `governed git ACTIVE` means Anthropic serves the session's git.
* One `[runner:warn]` line containing `the server withheld Anthropic-managed git for this session` means it doesn't, and the session fails to start.

If she finds neither line, she should check the runner's version. When it is older than v2.1.267, the fix is to update the runner.